A travel-planning service wants a coordinator with specialists for flights, hotels, rail, dining and more. Its developer needs to know how many distinct helpers fit, and whether searching several cities at once needs a separate saved hotel agent per city.

In Claude Managed Agents (beta), the coordinator's `multiagent` block holds two lists of saved agents. `subagents.predefined_agents`, for direct delegation, can name up to 20 unique agents. `workflows.predefined_agents`, for programs that run many agents in the background, can name up to 20 as well, because the limit applies to each list separately.

Duplicating the hotel agent is unnecessary. The coordinator can call multiple copies of each subagent, so one hotel entry serves several cities. Each agent works in its own session thread, and the copies must stay within the session's thread limit.